# What Claude prompt caching charges for

Prompt caching on the Claude API lets a request resume from a prefix of the prompt that an earlier request already processed. In the Messages API, a developer marks the end of a reusable prefix with a `cache_control` marker, called a cache breakpoint. The marker itself is free. The input side of the bill has three parts.

**Cache writes.** New content written to the cache with the 5-minute TTL (time to live) costs 25 percent more than base input tokens.

**Cache reads.** Content served from the cache costs far less than uncached input. The general rate is 10 percent of the base input token price, but some models are exceptions. A cost estimate should use the read price of the specific model, because no one figure covers every model.

**Regular input tokens.** Anything left uncached is billed as ordinary input.

Because charges follow the content that is actually written and read, a request does not become more expensive when it gains breakpoints. Extra breakpoints give control over which sections of the prompt can be cached independently of one another.

The write premium buys an entry with a limited life. An entry lasts 5 minutes unless the 1-hour duration is set. In both cases the cache type is `ephemeral`, which is the only type supported.

The gap between read and input prices has one surprising effect. Each model has a minimum cacheable prompt length, and shorter prompts are processed uncached. When a prompt is reused often and falls slightly short of that minimum, making it longer can reduce total spending. The longer version can be read from the cache at the low rate, while the shorter version is billed as regular input on every request.